What happens when an agent's answer doesn't fit the requested shape? With the Claude Agent SDK, a mismatch leads to another prompt: the SDK detects that the output fails validation and asks the agent again. This continues only up to a retry limit, and if validation still hasn't passed by then, the caller gets an error instead of data. The check-and-retry behavior belongs to the structured outputs feature, and the yardstick for every check is the JSON Schema the developer passed in.